A junior estimator opens an email with six attachments: two drawings, a 3D file, a spreadsheet and some notes. He wonders whether to log it as several jobs and how to sort out what each part is based on.

The `rfq-to-quote` skill in the Claude for Manufacturing plugin counts a multi-attachment package as one inquiry. Step 2 extracts the RFQ (request for quote) into an intake form. Missing items and ambiguous items are flagged separately, and every tolerance carries a record of how it was read.

Each line also gets a `geometry_path`, which says where its shape information comes from. The values are `C2` for a drawing, `C1` for a STEP file, `B` for a prior part, `A` for text only, and `none`. The later design step builds its estimating model according to that path.